Each evening, a moving company's PHP back office emails crews a note on tomorrow's forecast and the combined box count for their jobs. The mailer needs a single block of finished text from Claude. Tool requests and partial steps have no place in the email.

The PHP SDK's beta tool runner handles the tool calls, and its `runUntilDone()` method returns the final message. Create the runner with `$client->beta->messages->toolRunner(...)`, passing named arguments. Each tool is a `BetaRunnableTool`, which pairs a JSON schema definition with a closure that runs it:

```php
$client = new Client();
$runner = $client->beta->messages->toolRunner(
    maxTokens: 1024,
    messages: [
        ['role' => 'user', 'content' => 'Weather in Lyon? Also, what is 46 + 73?'],
    ],
    model: Model::CLAUDE_OPUS_5_6,
    tools: [$getWeather, $calculateSum],
);

$finalMessage = $runner->runUntilDone();
foreach ($finalMessage->content as $block) {
    if ($block->type === 'text') {
        echo $block->text, "\n";
    }
}
```

The echoed text becomes the body of the email.